**Q: Files I open never land next to my Claude tab in VS Code; they jump to a different split. Can I control how Claude uses editor groups?**

Two settings of the Claude Code VS Code extension cover this.

`claudeCode.lockEditorGroups` (default `true`, v2.1.274 or later) locks the editor groups that Claude starts for its tabs, so a file you open while a Claude tab is focused goes to another group. Turn it off to stop new locks. Groups that are already locked stay that way until you unlock them.

`claudeCode.openSessionsInActiveGroup` (default `false`, v2.1.335 or later) affects tabs opened from the sessions list. With it on, they use the active group when no editor group has Claude tabs.